Early in a program, a product manager needs a first ranking of four pump housing ideas for Friday's meeting. Nobody has simulated any of them yet. All she has is a weighted matrix scored by senior engineers from experience.

The trade-study-report skill in Anthropic's Claude for Manufacturing plugin still produces the scored comparison. When analysis results are missing for every option, it tells Claude to run the comparison on judgment alone and to say so throughout. Every score reads as judgment-based and is never presented as analysis-based. The skill accepts engineering judgment as a source of scores only when it is stated plainly as judgment, and the memo is a draft that an engineer defends in design review. Her readers will see on each figure that experience, not simulation, stands behind it.